The deployment script for a property management portal fails at the step that saves the maintenance-request agent. The log shows status `400` and a message naming the ticketing host as not allowed.

This response comes from the allowlist in self-hosted Claude Managed Agents. The server connects only to listed hosts of Model Context Protocol (MCP) servers, which supply agents with tools for other systems. Saving an agent whose MCP server host isn't listed returns a `400` error of this form, where `{host}` is the host in question:

```
MCP server URL host "{host}" is not allowed
```

To clear it, the developer adds that exact hostname to `mcp.allowed_hostnames` in the settings file, applies the change, and reruns the save. It helps to compare the names closely, because listing a parent domain doesn't cover its subdomains.